Sometimes only the invites for certain roles matter, such as those for `billing` or `admin` in a Console organization. The Claude API handles this with a filter that can appear several times in one request and that returns an invite when its `role` equals any of the listed values. The valid role names differ between Console and API organizations on one side and Claude Enterprise organizations on the other. This filter is `roles[]` on `GET /v1/organizations/invites`, the List Invites endpoint.